Oluwaseun writes a weekly letter about local restaurants. This Monday he has a pile of chores: check how last week's issue performed, fix up a half-finished draft, bring in a batch of new readers and drop one who asked to leave. He wonders whether the Tinysend plugin for Claude covers all of that or only the writing.

The plugin's tinysend-newsletters skill covers each chore. According to the Claude marketplace listing, it can read how tinysend newsletters and issues did, start a newsletter, write and edit drafts, and send an issue. On the subscriber side, it can add, import or remove subscribers.

The skill is meant for use when the person asks about their newsletters. Oluwaseun's question about last week's issue is that kind of request, so asking it is how he begins.